**Choosing a model for a ticket-routing agent**

A developer at a furniture retailer is building an agent that reads each support ticket, looks up the order and drafts a reply. The job has clear limits and repeats all day. Customers are waiting on the other end, so she wants quick answers, yet the drafts still have to be sensible enough to send.

Claude Sonnet 5.6 on the Claude API suits this job. It offers the best combination of speed and intelligence for well-scoped coding, agent and enterprise workloads, and a ticket agent with a narrow, defined task is a well-scoped agent workload.

She selects it with the model ID `claude-sonnet-5-6`. If her code was first written for Claude Sonnet 5.5, she reviews the breaking changes before switching, including the fact that Claude Sonnet 5.6 defaults to `medium` effort while Claude Sonnet 5.5 defaults to `high`.